Over the years a photographer has registered several web addresses with Muumuu Domain, GMO Pepabo's registration service, and has lost track of when each one expires. She also wants one old project address to stop renewing and needs to point another at a new host.

GMO Pepabo's MuuMuu Domain plugin in the Claude marketplace handles each of these through conversation. Users can review the domains they already own together with their expiration dates and check the details of any one of them. They can view a domain's nameservers and update them, and they can turn auto-renewal on or off. The photographer would list her domains to see the dates, switch auto-renewal off for the old project, and change the nameservers on the address that is moving.